**I added one repo to a Claude Tag Bundle and the others vanished**

*I sent just the new repository to the update call, thinking it would append. Now the ones a colleague added in claude.ai are gone. What happened?*

Update Bundle Repositories doesn't append. In the Claude Tag API (beta, Claude Enterprise only), the request accepts the write access list (`repositories`), the read-only list (`read_only_repositories`), or both. For each list you include, any entry you omit is removed, and entries added by a person in claude.ai get no special protection.

When you maintain your own copy of a list, call Get Bundle Repositories first. Merge the entries you want to keep into your copy, and then send the complete result.